High-value, complex tasks that call for specialized knowledge, or that go beyond the context limits of a single agent, are the cases where spending more tokens pays off, in Anthropic's view. Its guide "Building Effective AI Agents" concedes that running multiple agents uses significantly more tokens than a single interaction does. For tasks meeting those conditions, it says the gain in performance justifies the expense of a hierarchical, supervisor-led multi-agent system.